Credentials from the wrong organization can be caught at plan time when a Claude Platform Terraform configuration is tied to a single organization. Each plan then checks who the credentials belong to and stops on a mismatch. With the beta Anthropic Terraform provider, that check comes from setting `organization_id` in the `provider "anthropic"` block:

```hcl
variable "organization_id" {
  type = string
}

provider "anthropic" {
  organization_id = var.organization_id
}
```